**Do I really have to add every employee to the Claude app in OneLogin by hand? We have whole departments to onboard.**

No, OneLogin gives you two ways to assign people to the Claude application. In the app's Users tab you can assign individuals one at a time, or you can use Rules, which assign people automatically according to their role or group. For whole departments, a Rule based on role or group saves the manual work. Assignment comes after the SAML settings, the attribute mapping, and SCIM provisioning if you use it. It is part of OneLogin single sign-on setup for Claude Team plans, Enterprise plans, and Console organizations with a parent organization.